**Prompt injection found in an old tool result, ten turns back. Cleanup steps?**

Overwrite the result's content with a brief note and leave the block standing, since every `tool_use` in a Claude API conversation needs its `tool_result`:

```json
{ "type": "tool_result", "tool_use_id": "toolu_01", "content": "Removed." }
```

On Claude models with preserved thinking, such as Claude Opus 5.5, also delete every `thinking` and `redacted_thinking` block after the point where the injected text first showed up.

Cleaning the history doesn't reverse anything that already happened. The turns after the injected result might have acted on its instructions, so go through the tool calls made since then and undo whatever needs undoing.